Only eligible Claude Enterprise organizations can read a project's tags through the Claude Admin API, and the capability is still in beta. A team planning a script that pulls tags for a project should first confirm that its organization has access to project tags. The beta in question is the Admin API for project tags, and its retrieval endpoint is Get Project Tags.